**Store feedback in the Expo connector**

Store feedback is a feature of the Expo connector on the Claude marketplace. It reads reviews from the App Store and Google Play and replies to them, and it also reads crashes and TestFlight feedback. The connector's listed tools include three related to reviews:

- `appstore_reviews`
- `appstore_reply_review`
- `appstore_delete_review_response`